**Can I control how full the context gets before Claude Code compacts on its own? I assumed that was fixed.**

It's adjustable in Claude Code v2.1.221 or later with `/autocompact [auto|<tokens>]`. The command sets the auto-compact window, which is how full the context window gets before Claude Code compacts automatically.

```
/autocompact 500k
/autocompact auto
/autocompact
```

The first form sets a size in tokens. Passing `auto` returns to the window tuned for your model. With no argument, a dialog opens and shows the current window. Claude Code saves the value that you set to user settings and also applies it to the session that you're in.